The Anthropic Console gained prompt evaluation tools in an announcement that Anthropic published on July 9, 2024, titled "Evaluate prompts in the developer console." From that date, Anthropic said, users could generate, test and evaluate their prompts directly in the Console. The new features included automatic test case generation, in which Claude produces sample inputs for a prompt, and side-by-side output comparison, which shows the responses of different prompts next to each other.